Marek, a second-year analyst, only wants shortcuts for comparing peer companies and building a cash-flow valuation. He has no use for something that runs a whole workflow from start to finish.

The anthropics/financial-services repository, Claude for Financial Services, holds two kinds of components, and he needs only one. The first kind is the named, end-to-end workflow agent, such as the Pitch Agent, Market Researcher or GL Reconciler. Each ships as a Claude Cowork plugin and also as a Claude Managed Agent template deployed via `/v1/agents`. The second kind is the vertical plugin, which bundles the underlying skills, slash commands and data connectors by financial-services vertical.

Vertical plugins can be installed on their own. Marek can skip the agents and install only vertical plugins, which is the route the README gives for people who want `/comps`, `/dcf`, `/earnings` and the connectors without a full agent.